**Our users watch the coding agent live, and Claude Fable 5.2 jumps straight into tool calls without a word. Can a prompt fix that?**

Yes. Add this text to the system prompt for new conversations:

```text
Before you start, say in a line what you're about to do; brief updates while you work help the user follow along. Close with a short recap that stands on its own (what you found, what you did, and what's next), so a reader who only sees the last message has the full picture.
```

On Anthropic's coding tasks, Claude Fable 5.2 then wrote a message before its first tool call in every run. Output tokens per task rose by roughly 20 percent. Use it when a human is directly in the loop. For more updates, pair it with a harness reminder, a turn-scoped system message (beta) appended after several silent tool-calling steps, where mid-conversation system messages are supported.